A teacher reading the guide for a math check sees exactly the item the students saw, because the guide copies the handout's item number, prompt, figure and choices markup verbatim. A comment in the teacher template marks the spot:

```html
<!-- the same item-number / item-prompt / figure / choices markup as the student file, verbatim -->
```

The shared prompt wording also has to name any property that the answer depends on when only the figure shows it. Claude is given both instructions by the `k12-check-for-understanding` skill, which belongs to Anthropic's `anthropics/k12-teacher-skills` GitHub repository.